Held-out cases that were authored privately fall under the ordinary storage rule of `/claude-api hillclimb`, the loop for improving a Claude-powered app against an eval. Any number that will be reported must land in the recorded `vN/` layout, where `vN/` is the directory for round N. That covers the private cases themselves and their raw results. A run log must never be the only place where they exist.